`package_skill.py` does not create a package when a skill fails validation. The skill-creator guide, held in the plugin-dev plugin of anthropics/claude-plugins-official, says the script reports the errors and exits in that case. A skill is a folder built around a SKILL.md file that extends Claude's capabilities, and validation is the automatic check run before it is zipped. The guide's remedy is to fix any validation errors and run the packaging command again:

```bash
scripts/package_skill.py <path/to/skill-folder>
```